The prospect-intake skill of Anthropic's Claude for Financial Advisors plugin normally gives each of a prospect's files to a `statement-extract` subagent, but it sets a fallback. Claude is told to read a file inline itself, to the same extraction schema, in three cases: the dispatch errors, the dispatch is refused because the concurrent-subagent limit is reached, or the result hasn't come back by the time Claude would otherwise end its turn. The instruction closes with "never end your turn with a file outstanding."